**Supported secret backends for self-hosted Managed Agents, and their exact names?**

There are four. A self-hosted Claude Managed Agents server can keep vault credential secrets in an external secret manager, and the `type` key in the `secret_store` section of its settings file says which one:

| Secret manager | `secret_store.type` |
|---|---|
| AWS Secrets Manager | `aws_secrets_manager` |
| Google Cloud Secret Manager | `gcp_secret_manager` |
| Azure Key Vault | `azure_key_vault` |
| HashiCorp Vault | `hashicorp_vault` |

Each type takes its own location setting (`region`, `project`, `vault_url` or `address`, in the order of the table) along with a `prefix`. Changing `type` later cuts the server off from the secrets it already wrote, until you put the old value back.